An internal wiki bot has a search tool that hands Claude several long articles at once. The conversation then continues through more API calls, and the developer wants that bulky text stored for reuse across them.

Prompt caching on tool results fits this case. With the beta tool runner in the Claude SDKs, the helper that executes tools and loops until Claude finishes, you can mark a tool result with `cache_control`, using the value `{"type": "ephemeral"}`. The marker is particularly useful when a tool returns large amounts of data, document search results being a prime example, that should be cached for subsequent API calls.

In the Python SDK, after getting the result from `runner.generate_tool_call_response()`, each `tool_result` block is marked like this:

```python
block["cache_control"] = {"type": "ephemeral"}
```

The modified response is then passed to `runner.append_messages(message, tool_response)`.